**Did a fallback model serve this response?**

An application calling the beta Messages API of the Claude API may want to know whether the reply came from a fallback model rather than the requested one. Searching `content` for a block of `type: "fallback"` is the wrong test, because that block exists only when an earlier model ran and declined during the same turn. The correct check looks at the response's `usage.iterations` and asks whether it includes a `fallback_message` entry.